A monthly report on how many memory stores (persistent, workspace-scoped memory containers) were set up in Claude Managed Agents (beta) needs a time window and a decision about archived stores. The start of the window goes in `created_at_gte` and the end goes in `created_at_lte`, both of which compare against a store's creation time. Whether stores that have since been archived show up in the list is governed by `include_archived`. All three belong to `GET /v1/memory_stores`, the ListMemoryStores operation.